# What has to change before an errored plugin scan clears?

A content scan of a plugin version in the Claude Platform Plugins API can end with `content_scan.status` set to `errored`. The four possible `reason` values sort neatly by what must be different next time.

**The archive has to change.** `scan_invalid_archive` reports that the scan refused the version's archive or could not process it. Nothing was learned about what the files say, because the check never got that far. A repeat scan of that archive does not help, so change the files and store a new version.

**The scan has to run again.** `scan_did_not_finish` means that the scan did not finish or that its result is no longer available. The remedy is a new scan of the same files.

**Possibly nothing has to change.** `scan_unavailable` covers two situations: the scan could not run, or its result cannot be delivered at the moment. Checking the unavailable result therefore comes ahead of any other step.

**The configuration has to change.** A `null` reason shows that a compliance configuration, such as customer-managed encryption keys or zero data retention, prevented the scan. As long as that configuration is in place, no new scan can run. Work continues by storing a new version, which is not scanned and reads `content_scan: null`. Once the configuration is gone, get a new scan. Note the two different nulls: a `null` `reason` inside an `errored` scan, and a `null` `content_scan` on an unscanned version.

One limit applies to rescanning. If a new scan of the same files errors with the same `reason`, do not upload those files again; contact support.

The strings above are spelled with hyphens instead of underscores for requests that send the `ce-plugins-2026-09-01` beta.